A farmers' market organizer asks an assistant built on the Claude API whether to set up rain tents. The assistant's `get_weather` tool, a client tool that runs in the developer's code, throws an exception because the weather service answers with HTTP 500. The current code swallows the exception and returns an empty string.

Claude should receive the actual error. The code sends a `user` message holding a `tool_result` block, puts the error text in `content`, and sets `"is_error": true`:

```json
{
  "role": "user",
  "content": [
    {
      "type": "tool_result",
      "tool_use_id": "toolu_01A09q90qw90lq917835lq9",
      "content": "ConnectionError: the weather service API is not available (HTTP 500)",
      "is_error": true
    }
  ]
}
```

The `tool_use_id` is the `id` of the `tool_use` block that requested the call. As with any tool result, this message follows an `assistant` message containing the response's `content`, unchanged.